**`stop_reason: "refusal"` in the Claude Agent SDK for TypeScript**

`stop_reason: "refusal"` marks a refusal error message in the Claude Agent SDK for TypeScript. Version 0.3.162 made these messages carry it, together with `stop_details`, on the assistant message and in session transcripts. With these fields, SDK consumers can detect refusals without text-matching the content of the error.